Seven tool names, `insert_bios`, `insert_asset`, `get_tombstone_filters`, `get_bio_filters`, `get_asset_folders`, `find_features` and `executive_summary`, are part of the tool list of a Claude marketplace plugin for PowerPoint. The plugin is auxi, which can bring team bios, deal tombstones and content library slides into a deck once an admin has configured the organization's content library in auxi.